**Conversation and approvals stay in your code; execution can move to the SDK**

Opening a turn with a `user.message`, displaying what the agent says and confirming paused tool calls remain the developer's work in a Python client for Claude Managed Agents, done in an event loop. The remaining chores around custom tools can be handed off: running the calls that were allowed, sending back their results, and reconnecting. The SDK component that accepts those chores, and none of the first three, is the session tool runner, `client.beta.sessions.events.tool_runner`. It is meant to run next to that event loop rather than replace it.